A restricted compliance configuration, such as zero data retention, changes how channel removal works in the Claude Tag API (beta, Claude Enterprise organizations only). An organization with such a configuration can't turn Claude off through the API. Its request to remove a Slack channel therefore succeeds even while Claude is on, whereas removal usually needs Claude off. Group direct messages, and channels with certain settings that an owner manages in claude.ai, are still rejected with `400` for these organizations.